**Q: Which `stop_reason` tells me a Claude Managed Agents turn was cancelled by `user.interrupt`? I'm matching on something like "interrupted" in my event loop and it never fires.**

No such stop reason exists. A turn stopped by `user.interrupt` ends with `stop_reason: end_turn`, exactly what a turn reports when it completes by itself. A drain loop, meaning code that reads the session's events until the turn ends, cannot tell the two cases apart from `stop_reason` alone.

Keep that state in your client. For example, set a flag when you send the interrupt, then consult the flag when `end_turn` arrives to decide whether the turn was cut short.